**I assumed that changing a Claude project document would only ever appear as a delete followed by a new upload. Is there a separate event for edits?**

There is a dedicated type. The Compliance API activity feed (`GET /v1/compliance/activities`) uses `claude_project_document_updated` (object name `ClaudeProjectDocumentUpdated`) to record that the content of a document in a Claude project was replaced in place.

Two tagged IDs are required on the record: `claude_project_document_id` for the document whose content was replaced, and `claude_project_id` for the project that contains it. Optional fields include `filename` and `inference_hooks_not_checked_reason`, which says why the new content was stored with no verdict from the Inference hooks endpoint. A filter that lists only the upload and delete types will leave these in-place replacements out, so add this type to `activity_types[]`.